**Assumptions versus the trap check in `is-this-a-problem`**

The `is-this-a-problem` skill belongs to the product-legal plugin in Anthropic's anthropics/claude-for-legal repository. Its trap check covers questions that are fine on the surface but may have a twist. For these, Claude is instructed to ask "One question, not a checklist" before answering, and to flag and route for research when the response suggests a real issue. Several common assumptions are challenged in its trap table.

**Assumption: an internal tool raises no legal question.**
The skill notes that internal tools still process personal data. Its catch is: "Whose data does it touch? Employees, customers, third parties?"

**Assumption: doing something similar already settles the matter.**
In the skill's words, "the delta is where the issue usually is", so Claude asks what is actually different.

**Assumption: one more vendor in an integration changes nothing.**
That vendor may touch a new data category, potentially implicating privacy and vendor-risk regimes. The thing to establish is what data flows to it.

**Assumption: an AI vendor or LLM is an ordinary purchase.**
Vendor AI terms may permit training on inputs, and the use case may need an AIA, which AI governance triage confirms is done before the feature ships. The catch is: "Is there an AI addendum? What data goes into the model?"

**Assumption: adding AI to an existing feature is a small change.**
It may be a new use case that is not in the registry and may trigger an AIA requirement, so Claude asks whether the AI is assistive or automated and who it acts on.

Both AI cases are routed to `/ai-governance-legal:use-case-triage`. In none of the five is Claude meant to pattern-match to a legal conclusion from the question alone.